**Test plan: a tag sync for Compliance API remote sessions**

The component under test mirrors tags, labels such as a cost code that users at eligible Claude Enterprise organizations set on remote sessions they own outside any project. Both remote session endpoints return a `tags` object formatted like a chat's `tags`.

**T1. Tag edited on a standalone session.** Feed in a `ccr_session_tags_updated` activity from the Activity Feed. The sync must call `GET /v1/compliance/apps/sessions/remote/{session_id}/messages` and read `session.tags` for current values, because the activity holds only the IDs of changed tag keys, never key text or values.

**T2. Tag edited where a chat continues.** For a session that a chat continues in, the change is recorded as `claude_chat_tags_updated`. Fail the test if the sync waits for `ccr_session_tags_updated`.

**T3. Activity poll shows nothing.** Return no new entry from an `order_by=updated_at` listing while a tag changes. The sync must still update, since that poll can miss tag changes.

**T4. Session moved into or out of a project.** Emit no `ccr_session_tags_updated`, matching the API, which doesn't record one for a move.

**T5. Empty object.** Return `"tags": {}`. The sync must not conclude that the session is untagged. The empty object can also come from cases such as project membership, storage under a customer-managed encryption key, or an organization that isn't eligible for tags.

**T6. Project check after T5.** Confirm that the sync reads `claude_project_id` from the list endpoint. In a transcript response the field is `null` for every session.

**T7. Unreadable tags.** Return a 503 for the entire request, as the API does when one session's tags can't be read. The sync must retry with backoff.